Server-side compaction does not count as rewriting a tool result, and neither does server-side context editing. That makes compaction the replacement for pruning tool results in your own code on Claude models with preserved thinking, such as Claude Sonnet 5.5 and Claude Haiku 5.5. It does not remove every risk. Any turns you keep after the compaction's summary have their own rules on whether their thinking is sent back or removed, and the Claude API request can still fail.